Site reliability engineer Ben inherited a Microsoft Foundry deployment whose name gives no hint of the model behind it. His team's laptops run different Claude Code versions, and he needs to know how much context each one believes the model can take.

Claude Code reads the model from the deployment name. If it can't match the name to a model, it assumes a 1M token context window by default, so Ben should set the real window if the deployed model accepts less.

Older installs behaved differently. Before v2.1.323, Claude Code assumed 200K by default for an unmatched name. On those versions, Ben appends `[1m]` to the name in the model variables, such as `ANTHROPIC_DEFAULT_OPUS_MODEL`, if the model accepts 1M.

He can also make the name matchable, either by naming the deployment with its model ID or by mapping it with `modelOverrides` in `settings.json`.